Choosing `none` for `tool_choice` does not by itself remove tool overhead from a Claude API bill. If the request still provides a tool in `tools`, it pays for the tool definitions and also for a special system prompt that enables tool use, at the same count as `auto` (497 tokens on Claude Opus 4.6). The count falls to 0 when `none` is paired with no `tools` at all. This automatically included tool use system prompt varies by model and has a separate count for `any` and `tool`.